Membership in a project within the new projects experience decides whether cloud-hosted Claude Code work can be retrieved for compliance purposes. If the session belongs to such a project, the Compliance API remote session endpoints return it. If it does not, the session is outside coverage. This rule concerns Claude Code cloud sessions, meaning sessions that run on cloud infrastructure in place of the user's computer.